No **Workspace geo** field appears in the Claude Console, the workspace's inference geo settings can't be adjusted, and Managed Agents isn't listed for data residency. These traits describe one of the three platforms offering Claude's geographic controls. Workspace geo covers data at rest and endpoint processing, and inference geo covers where inference runs. The platform, where data residency is listed for the Messages API only, is Claude Models on Google Cloud (Anthropic managed).